A help desk lead, Rafael, handles four kinds of tickets about individual Zoom accounts: look someone up, change their account, switch it off, or remove it. He wants one endpoint for each ticket type.

In the Zoom SCIM2 API, Zoom's API for users and groups, all four share the path `/scim2/Users/{userId}` and differ by HTTP method. The Zoom Plugin's SCIM2 reference in Anthropic's knowledge-work-plugins repository pairs each method with a summary and an operation ID:

```
GET    /scim2/Users/{userId}   Get a user          userSCIM2Get
PUT    /scim2/Users/{userId}   Update a user       userSCIM2Update
PATCH  /scim2/Users/{userId}   Deactivate a user   userADSCIM2Deactivate
DELETE /scim2/Users/{userId}   Delete a user       userSCIM2Delete
```

Rafael maps lookups to GET and changes to PUT. Deactivation and deletion are separate operations, so switch-off tickets go to PATCH and removal tickets go to DELETE.